`/ppt-template` teaches Claude your firm's branded PowerPoint layouts. It is one of the ways to customize Anthropic's financial services plugins, which are designed as starting points for a firm's own workflows. Other customizations include adding firm terminology and formatting standards to skill files, swapping or adding MCP connectors, and adjusting workflow instructions.